**Worked example: a keyword funnel with the Saypage plugin**

Suppose a cook posts a Reel about a pasta dish and wants viewers to reach the recipe. The Saypage plugin for Claude says in its marketplace listing that it helps turn a Reel's views into customers with a page, a keyword DM (direct message) and a review of each step. The cook's funnel could be assembled as follows.

**The page.** According to the listing, Saypage builds and hosts web pages on the user's own saypage.page address, and recipe pages are one of the named types, alongside link-in-bio pages, menus and guides. It sends a page by Instagram DM to followers who comment a keyword.

**The caption.** The instagram-caption skill writes text that works before Instagram's "… more" cut. It supplies a first line, a body, one call to action, search words and up to five hashtags. Often the caption carries a "Comment KEYWORD" ask tied to a Saypage DM automation, so the cook might ask viewers to comment PASTA.

**The messages.** For the comment-to-DM automation, the dm-writing skill writes the messages and button labels: opening message, link message, follow request, email request and public reply. It also helps answer someone who wrote first.

**The review.** Once the funnel is running, the funnel-review skill follows it from the Reel's views to comments, DM taps, links sent, page visits and the sales that the cook reports. If the cook has several funnels going, the skill compares them with each other.

Separately, the listing says a creator like this one can get paid by brands with a media kit page built from their real numbers.